**From a plain-language idea to a Form.io application**

A user may have only an idea, stated in everyday words, for an app backed by a Form.io project, or may want a new feature added to an existing app. The Form.io plugin in the Claude marketplace has a skill that orchestrates both kinds of request and serves as its default for "build me an app." This orchestrator is named formio-application.